**One token file, two kinds of infrastructure**

A team runs some Claude API clients in a Kubernetes cluster and others on bare-metal servers, all federating through SPIRE. Each client needs a current JWT-SVID, the signed JWT that proves its workload identity, in a file it can read. In the cluster, a sidecar container writes the token to a memory-backed volume shared with the application. On the servers, as on VMs, a system service next to the workload writes it to a directory both are pointed at. The program in both roles is spiffe-helper.